Summaries, case PDFs and focused opinion passages are three kinds of material that Claude can retrieve through the Descrybe Connector, according to the Descrybe Legal Engine listing in the Claude marketplace. The connector, built for work with U.S. primary law, has four tools whose names begin with `get_case`: `get_case_details`, `get_case_pdf`, `get_case_passages` and `get_case_summary`.